To save setup time, a developer building a code-migration agent plans to put a small cron script on the same machine that executes the agent's tools. The script would check the backlog, so he intends to export his organization's key there.

That placement is the risk. In self-hosted Claude Managed Agents (beta), setting `ANTHROPIC_API_KEY` on the worker host, the machine running the worker that handles sessions, exposes an organization-scoped credential to agent tool calls. The queue statistics endpoint and the stop endpoint each accept two credentials: the organization API key or the environment key. The recommended arrangement is to call them from outside the worker host using the organization API key. He should move the cron script to a separate monitoring machine, set `ANTHROPIC_API_KEY` there, and leave it unset on the worker host.